**The Notion `synced_block`**

A `synced_block` in the Notion API is either an original or a reference to an original, and its payload shows which:

```
{synced_from: null | {block_id}, children?}
```

When `synced_from` is `null`, the block is the original. When it holds `{block_id}`, the block is a reference. The `children` field is optional. The notion-api skill in Anthropic's claude-tag-plugins repository gives this shape in its Notion API reference.